Ravi runs the backend of a recipe-publishing site and wants one lead agent to pass drafts to a nutrition helper and a copy-editing helper. His first attempt put the helpers in the lead's `tools` list, next to its toolset.

In Claude Managed Agents (beta), the list of agents a coordinator can delegate to is called a roster, and it is not a `tools[]` entry. It goes in `multiagent`, a top-level field on `agents.create()` and `agents.update()`. The type is `multiagent_20261001`, and `subagents.predefined_agents` takes up to 20 entries.

```python
lead = client.beta.agents.create(
    name="Recipe editor",
    model="claude-opus-5-6",
    system="Delegate nutrition notes to the nutrition agent and edits to the copy agent.",
    multiagent={
        "type": "multiagent_20261001",
        "subagents": {"type": "enabled",
                      "predefined_agents": [nutrition.id, copy_editor.id]},
        "workflows": {"type": "disabled"},
    },
)
```

The Python SDK sends the `managed-agents-2026-04-01` beta header automatically. On Amazon Bedrock, `multiagent` accepts only the older `coordinator` type.